**`where.exe ssh-keygen` for Claude Desktop SSH problems on Windows**

This command shows whether `ssh-keygen.exe` is on the user's `PATH`:

```text
where.exe ssh-keygen
```

Run it in a new Command Prompt or PowerShell window, as the user who runs Claude Desktop. Before that, if `sshClientPath` is set, look for `ssh-keygen.exe` next to the program it names. When both checks come up empty, install Win32-OpenSSH 9.4 or later and run the command again to confirm the result. Finish by quitting and reopening Claude Desktop.